A `name` collision inside one `skills/list` result places a duty on the host under SEP-2640, the Final-status MCP Skills Extension proposal created 2026-04-23. The `skills/list` method returns the Agent Skills a server serves, and when two of its entries share a `name`, the host MUST disambiguate them. One way is to use the path segments that differ, such as `billing` and `support` in `acme/billing/refunds` and `acme/support/refunds`. Silently discarding one entry, or silently preferring one, is not allowed.